**Q: I've run RMM tooling for years, so I can already look up a device quickly. I figure the main point of the LogMeIn Resolve connector for Claude is just faster single lookups?**

The connector's listing in the Claude marketplace puts the main value somewhere else. It says the connector is "most valuable where endpoint data meets everything around it." Two examples follow. One is correlating an alert with the ticket it produced. The other is turning device and ticket history into a report a client can read. Both join data from LogMeIn Resolve's device monitoring with helpdesk records. Looking up fleet information is still among the listed uses, including device health, alerts and inventory, but the listing ranks the cross-referencing work highest.